**I switched our self-hosted Claude Managed Agents server to `vertex`, but `ANTHROPIC_BASE_URL` and `ANTHROPIC_API_KEY` are still in its environment. Will they interfere?**

They won't. Once `inference.provider`, the setting that selects where model calls go, holds any value other than `anthropic`, a self-hosted Claude Managed Agents server disregards three variables: `ANTHROPIC_API_KEY`, `ANTHROPIC_AUTH_TOKEN`, and `ANTHROPIC_BASE_URL`. It also has no need for a Claude API key. This applies to `vertex`, `bedrock`, `foundry`, and `gateway`.

A single exception exists. If you run a model gateway and tell the server to read the gateway's key from one of those variables, the server does use that variable. With `vertex`, authentication comes from Google Application Default Credentials.